The Claude Fable usage rules do not vary among Claude on the web, Claude Mobile, Claude Desktop, Claude Cowork, and Claude Code. On Max, Ultra, and premium Team or seat-based Enterprise seats, up to 50% of weekly limits can go to Fable 5.2, Fable 5.1, and Fable 5, after which the user pays with usage credits or changes model. On Pro and standard Team or seat-based Enterprise seats, Fable runs on usage credits from the start. Usage credits pay for usage beyond what the plan includes.